**My company pushes a server called `search` to everyone's Claude Code, and my project's `.mcp.json` has its own `search`. Which one wins? I figured the project one, being more specific.**

The company's server wins. One provided through `managedMcpServers`, the managed setting (v2.1.259 or later) that gives all users remote MCP servers alongside their own, takes precedence over a server with the same name in local, project, or user scope.

For two other kinds of server, the overlap is judged by URL. The provided server also beats a plugin server or a claude.ai connector that points at the same URL.

So while the organization's `search` is present, yours isn't the one in use. If your project needs a different server, give it a name that doesn't collide.